**Why would a daily Claude scheduled deployment fire two times in one night? Ours is set for 1:30 AM local and sends a summary that should only go out once.**

Check whether that was the night daylight saving time ended. Scheduled deployments in Claude Managed Agents (beta) match cron expressions against local wall-clock time, and on a fall-back day any time that occurs twice fires twice. The reverse happens on a spring-forward day: a wall-clock time that doesn't exist, such as 2 AM, is not triggered at all.

You have two ways out when a duplicate or a missed execution is unacceptable. Move the job outside the 1–3 AM local window, for example to 4 AM, or schedule the deployment in UTC.